`AnthropicAWS`, the beta Python client for Claude Platform on AWS, reads `AWS_REGION` and `ANTHROPIC_AWS_WORKSPACE_ID` from the environment. Passing `aws_region` or `workspace_id` at creation overrides the matching variable. TypeScript and PHP name these options `awsRegion` and `workspaceId`, and Go names them `AWSRegion` and `WorkspaceID`. The client fails with an error when it finds no workspace ID, or when it needs a region and finds none.

```python
from anthropic import AnthropicAWS

client = AnthropicAWS(aws_region="us-west-2")
```